**How to read Anthropic's legal deployment guide by role**

Anthropic's deployment guide for the legal industry, introduced in the May 15, 2026 article "Deploying Claude across the legal industry," holds material for several kinds of reader. A firm or legal department can divide the reading according to who needs which part.

**Lawyers looking for their own kind of work** can start with the use cases. The guide sorts Claude use cases into four groups: in-house departments, transactional practice, litigation and disputes, and compliance and regulatory work.

**Practice leaders looking for ready-made tools** can turn to the plugins. Twelve pre-built practice-area plugins for Claude are presented, and together they span Commercial, Corporate, Employment, Privacy, Product, Regulatory, AI Governance, IP (intellectual property), and Litigation work.

**In-house counsel who want to see a working example** can read how Anthropic's own legal team uses Claude. The guide shows that team applying Claude to accelerate its most tedious processes, with contract redlining and marketing content reviews given as examples.

**CIOs (chief information officers) and IT leaders** have a part written around the questions they ask. It gives answers on five topics:

- hosting;
- retention;
- privilege protection;
- SSO (single sign-on);
- audit.